**The `memory` fallback for the MCP Inspector in containers**

`memory` is the MCP Inspector secret store that holds credentials for the current session only. The Inspector falls back to it in a container that has no reachable keychain and whose secrets directory is not on a mounted volume. The reasoning is that a file written to the container's writable layer would be lost anyway. When a volume does cover the secrets directory, the fallback is the `file` store instead, and the saved credentials survive a restart.